A team asked their administrator, Mei, to approve an MCP server called `internal-tool` for Claude Code. She added it by name to the approved list, and the team reported that it was still blocked.

Her list already held a URL entry and a command entry:

```json
{
  "allowedMcpServers": [
    { "serverUrl": "https://mcp.example.com/*" },
    { "serverCommand": ["python", "/usr/local/bin/approved-server.py"] },
    { "serverName": "internal-tool" }
  ]
}
```

In an `allowedMcpServers` list with both `serverUrl` and `serverCommand` entries, a `serverName` entry never matches anything, since both transport types already have stricter entries. Remote (HTTP or SSE) servers count a name only when no URL entries exist, and stdio servers count a name only when no command entries exist. Mei replaces the name with the server's URL if it is remote, or with its exact command array if it is stdio.